Upbound Hub is the central API for an Upbound Platform deployment, according to the description of the `upbound-hub` skill in the Upbound plugin on the Claude marketplace. That description says the Hub gives one cross-fleet view, and the things it lists within that view include control planes, spaces, realms, types, packages, resources and identity providers. The `upbound-hub` skill exists to query and mutate this API.